**Q: I'm new to licensing. If I run a GPLv3 program like FFmpeg 7.0.2, my understanding is that its output doesn't automatically come under the GPL. Have I got that right?**

Yes. Section 2 of GPLv3, "Basic Permissions," says output from running a covered work (the unmodified program or a work based on it) falls under the license only if that output, given its content, constitutes a covered work. The full text appears in THIRD_PARTY_NOTICES.md in the anthropics/skills repository as the license for FFmpeg 7.0.2.

Section 2 also affirms your unlimited permission to run the unmodified program and acknowledges fair use or equivalent rights provided by copyright law. All rights under the license last for the term of copyright on the program and are irrevocable provided the stated conditions are met.